The Microsoft 365 connector for Claude Desktop reaches members after an administrator saves the **Microsoft 365** card on the Claude for Government Config page. Delivery happens per member at one of two moments: the next time that member's Claude Desktop starts, or the next time the member signs in to Claude for Government. The connector is what lets Claude read the member's Outlook, OneDrive, SharePoint and Teams content.